Support tickets keep reaching Dev, the product manager of a coding assistant that connects to MCP servers. Users complain about signing up at each new server and pasting IDs into a settings screen. An engineer suggests that the team do all the sign-ups before release.

Both routes are pre-registration, meaning manual registration of a client with each server. The Model Context Protocol proposal SEP-991, created 2025-07-07, names a limitation for each. Pre-registration by developers is impractical because servers may not exist when the client ships. Pre-registration by users creates poor UX because it requires manual credential management.

For servers the team has never heard of, SEP-991 proposed Client ID Metadata Documents: the client hosts a JSON metadata document at an HTTPS URL and uses that URL as its client ID. Dev's engineers should take exact requirements from the current MCP specification, since SEP-991 is a historical record.